**False positive diagnostics in a monorepo (Claude Code)**

False positive diagnostics are errors that a language server reports even though they aren't real. With a Claude Code code intelligence plugin in a monorepo, they can appear as unresolved imports for internal packages when the language server isn't configured for the workspace. Nothing needs fixing on the Claude Code side, and Claude can still edit code while these diagnostics are present.